To find out when someone created or shared a snapshot of a Claude chat, query the Compliance API activity feed and filter by type. Every matching record names the snapshot in `claude_chat_snapshot_id` and the chat in `claude_chat_id`, since both strings are required. The type to ask for is `claude_chat_snapshot_created`:

```
GET /v1/compliance/activities?activity_types[]=claude_chat_snapshot_created
```